**Choosing a model in a Go request to the Claude API**

Picking which model answers a request is a matter of one struct field when using the Anthropic SDK for Go. The request parameters, held in `anthropic.MessageNewParams`, include a field called `Model`. Its value can be a constant that comes from the `anthropic` package. One such constant is `anthropic.ModelClaudeOpus5_6`:

```go
params := anthropic.MessageNewParams{
	Model:     anthropic.ModelClaudeOpus5_6,
	MaxTokens: 1024,
	Messages: []anthropic.MessageParam{
		anthropic.NewUserMessage(anthropic.NewTextBlock("What is a quaternion?")),
	},
}
```